An onboarding checklist at a travel-planning company told new engineers to add a special header to any request for a long, day-by-day itinerary. A hire who started in late August 2024 forgot that step and worried that the two-week itineraries would come back too short.

The checklist was out of date. The step referred to this line, introduced on July 15, 2024 as a beta switch for outputs of up to 8,192 tokens from Claude Sonnet 3.5:

```
anthropic-beta: max-tokens-3-5-sonnet-2024-07-15
```

On August 19, 2024, outputs of 8,192 tokens on Claude Sonnet 3.5 came out of beta, and requests no longer required the `max-tokens-3-5-sonnet-2024-07-15` header. The new engineer's itinerary requests to Claude Sonnet 3.5 could reach that length without it, so the fix was to delete the step from the checklist.